**Q: Do I have to paste a key into my code to get past `authentication_error` on the Claude API, or is there a cleaner setup?**

You don't need a key in the code. There are two standard fixes for a 401 `authentication_error`. The first is to set the `ANTHROPIC_API_KEY` environment variable:

```bash
export ANTHROPIC_API_KEY="<your API key>"
```

The second is to sign in with the `ant` command-line tool:

```bash
ant auth login
```

After `ant auth login`, leave the SDK client constructor empty, meaning you pass it no credential arguments. If you take the environment variable route, use a key that has not been revoked or deleted, because either condition also causes a 401. This error is not retryable, so fix the credential before sending the request again.